**Get Plugin Usage (Claude API, beta organization analytics)**

Get Plugin Usage is an endpoint in the beta organization analytics part of the Claude API:

```
GET /v1/organizations/analytics/plugins
```

It reports, plugin by plugin, how much an organization installed and invoked plugins. The numbers cover three surfaces: Claude Code, Cowork, and Chat and Cowork unified, which is the name for Cowork's features inside claude.ai chat. Results are paginated and sorted by plugin name. The API key used for the call must carry the `read:analytics` scope.